`mcp-tunnel`, `tunnel-connect`, `tunnel-setup`, `tunnel-ca`, and `tunnel-tls` are Kubernetes Secrets that a Helm install of a Claude Enterprise MCP tunnel can hold.

| Secret | Contents |
| --- | --- |
| `mcp-tunnel` | Certificate authority (CA) and server certificate, stored by setup |
| `tunnel-connect` | Connect token |
| `tunnel-setup` | Setup token |
| `tunnel-ca` | Your own CA |
| `tunnel-tls` | Your own server certificate |

Replacing a connect token or your own CA changes the name of the Secret.